**How long can a conversation sit idle on the server?**

Five minutes is the limit, counted from the last request. A chat with Claude that exchanges a turn every couple of minutes keeps renewing that window, because each response the Messages API stores restarts it, whereas a longer pause lets the held conversation expire. Within at most 1 hour of its final use, the API deletes it. There is no call for erasing it sooner, viewing it or listing what is held. These limits apply to message threads, the beta feature enabled with the `thread` request field.